**Why Terraform can't distinguish a deleted federation issuer from a hidden one**

A deleted federation issuer and one that your credential may not see look alike to the Anthropic Terraform provider. The Claude API answers "not found" if a login or federation profile is missing `org:admin`, or if the login's owner is no longer an organization admin, whereas an API key is clearly refused. Service accounts, workspace service accounts and the other federation resources behave likewise. Terraform keeps already-managed resources in state, and plan, apply and destroy all halt with an error such as "Cannot tell whether the resource exists".